**Q: Impressions are the biggest number in my account, so an ad report from the Small Business plugin should open with them, right?**

A: No. The diagnostics reference of the ad-manager skill in Anthropic's Small Business plugin says plainly, "Never lead with impressions." Impressions only count how many times an ad showed, and the reference warns that they reward cheap, worthless audiences. It tells Claude to lead with cost per result when tracking exists. When the business's CRM (customer relationship management system) can supply cost per closed job, Claude is told to lead with that figure, which the reference describes as the number that matters.